`~/.claude/skills/` and `.claude/skills/` are the two locations for custom Agent Skills in Claude Code. The first holds personal Skills and the second holds project-based Skills. Each Skill is a directory with a `SKILL.md` file, and no API upload is needed because Claude Code Skills are filesystem-based. Claude Code plugins provide an additional way to share them.

```text
~/.claude/skills/    personal Skills
.claude/skills/      project-based Skills
```